**One custom connector on Claude's Free plan**

A person on Claude's Free plan can link one remote Model Context Protocol (MCP) server by URL, because Free is capped at a single custom connector. A paid plan isn't required to use the feature. Adding a remote MCP server by its URL as a custom connector works across six plans: Free, Pro, Max, Ultra, Team, and Enterprise, with the one-connector cap applying to Free.